An API response often holds objects inside objects: a payload with a message, errors that each have a code and a detail, metadata with a request ID. For Claude structured outputs, which hold a response to a JSON schema, each inner object can be its own Pydantic `BaseModel`. The outer class refers to them, and the Anthropic Python SDK receives that outer class as `output_format`.

```python
from pydantic import BaseModel

client = Anthropic()


class Metadata(BaseModel):
    request_id: str


class APIError(BaseModel):
    code: str
    detail: str


class Payload(BaseModel):
    message: str


class APIResponse(BaseModel):
    status: str
    data: Payload
    errors: list[APIError] | None = None
    metadata: Metadata


response = client.messages.parse(
    model="claude-opus-5-6",
    max_tokens=1024,
    output_format=APIResponse,
    messages=[{"role": "user", "content": "Report an invalid email for req_2abc3def."}],
)
```